A finance analyst is reviewing a proposal for AI-drafted customer email and has one column for hours saved. She asks whether time is really the benefit worth tracking.

Jared Sires, who built the Gmail drafting tool CLAFTS (Claude Drafts) at Anthropic with Claude Code, estimated that it saved him two to three hours a day. Anthropic's June 5, 2026 article also puts the figure at 10–15 hours per week. The change he cared about most, though, was accuracy. Because Claude pulled current product details from documentation on every draft, customers received answers tied to whatever had shipped most recently instead of whatever Sires happened to remember. He also described a change in how he spent his day: "After CLAFTS, I was actually able to do more of what I wanted to do, which is sales."